Three ingredients are enough, by Anthropic's account, to examine your own code and systems with the sort of model attackers would use and to get there first: an agent running in isolation, a verification step that filters out noise, and a route into the triage process you already have. Anthropic states that this is achievable with an LLM today. Among the measures under "Find bugs before you ship them" in Anthropic's "Preparing your security program for AI-accelerated offense," the top priority goes to this one, called AI vulnerability scanning.